**How the Daily brief agent reaches Slack and GitHub**

The Daily brief agent, a Claude Managed Agents quickstart, uses a different route for each service. For Slack it calls `conversations.history` and `chat.postMessage` with `curl`, using `$SLACK_BOT_TOKEN`, an environment variable that the vault substitutes and that is limited to slack.com. For GitHub it reads through the GitHub MCP server with a read-only `static_bearer` token. Both credentials come from the same vault.